**Telling which mod drew something in the VS Code chat panel**

Someone using Claude Code in VS Code may see a framed block marked **Edited by the token-chart plugin**, or another marked **From the token-chart plugin**. Such a frame shows that a mod, which is a plugin with code that can draw in the interface, produced or rewrote the content inside it. The name in the text, here `token-chart`, is the plugin's name. The extension's chat panel adds the frame and the label itself.